**Exercising the rejection path for altered history**

A mismatch between a `thinking` block and the history before it can end in a dropped block or in a failed request on preserved-thinking models like Claude Sonnet 5.5. The failing outcome can be checked separately: the tampered replay should draw a 400 from the Claude API where a `thinking_dropped` entry would otherwise appear. Adding `--mode error` to the Python probe's self-test requests that behavior:

```text
python3 shared/preserved-thinking-migration/drop_block_probe.py --self-test --model <the target model id> --yes --mode error
```